**Does Zoom Contact Center have a separate endpoint just for an outbound campaign's status? I think I remember seeing one.**

You remember correctly. The Zoom Contact Center API has a dedicated status operation, a PATCH on the campaign's path with `/status` appended:

```
PATCH /contact_center/outbound_campaign/campaigns/{campaignId}/status
```

Its operation ID is `Updateanoutboundcampaignstatus`, spelled as one run-together word with a capital U. It is listed apart from the general update, `updateOutboundCampaign`, which is a PATCH on `/contact_center/outbound_campaign/campaigns/{campaignId}` without the suffix. Both belong to the Campaigns tag in the Contact Center endpoint inventory of the partner-built Zoom plugin for Claude.